**Identifier-based filters on the TRES Finance Transactions tab**

A large share of the filters that the tres-ledger-link skill (part of the TRES Finance plugin for Claude Code) can place in a ledger URL are multi-select: each parameter holds one or more values joined by commas. What counts as a valid value differs from one parameter to the next.

Five parameters deal with wallets and counterparties. The organization's own wallets go in `internalAccounts`, identified by their numeric database IDs. Groups of wallets go in `tags` as wallet group IDs, with the special value `no-label` for unlabeled ones. The other side of a transfer is addressed through `thirdPartyAccounts`, which takes the raw address string of an external account, meaning the sender or receiver identifier on a sub-transaction; that address need not be a named contact in the system. Contact group IDs belong in `customNameLabelTags`, and raw unidentified address strings belong in `addresses`.

A second set narrows the view by what a transaction involves. The parameters `assets`, `automations`, `applications` and `protocols` each take IDs of the matching kind. `functions` takes decoded function names, `methodIds` takes 4-byte hex method IDs, and `transactionHash` takes one or more transaction hashes. A method filter looks like this:

```
?methodIds=0xa9059cbb
```

Users describe filters in plain English, so the exact ID is often missing from a request. In that situation the skill directs Claude to query the BFF by way of the `execute` MCP tool and retrieve the ID before building the link. Guessing an ID is explicitly disallowed.